Only one arrangement falls outside the rule that outcomes in Claude Managed Agents cannot be covered by zero data retention: running self-hosted Managed Agents under Legacy ZDR. In all other cases this beta feature, which has an agent revise its work until a grader's rubric is met, is not eligible for ZDR. Both parts of the exception matter, because it names the self-hosted form of Managed Agents and the Legacy ZDR arrangement together.